How much may each person in a Claude Enterprise organization spend, and how much have they used so far? An admin can get both answers for every current member from the Spend Limits API, along with the hierarchy level that produced each limit, reported in `source`. Spending to date arrives as `period_to_date_spend`. The endpoint is `GET /v1/organizations/spend_limits/effective`, and authentication uses an Enterprise Admin API key that the primary owner created with the `read:spend_limits` scope. The API serves Claude Enterprise only, not Claude Console organizations.